# Troubleshooting Microsoft Entra tokens for Claude API federation on Azure

These entries cover Azure workloads that use Workload Identity Federation (WIF) to exchange a Microsoft Entra ID token for an Anthropic access token.

**The token request returns `AADSTS50001` or `AADSTS500011`.** Both codes mean "resource not found in tenant". The first comes from managed identity endpoints and the second from the Entra token endpoint. Entra could not find the requested audience, which must exist as an app registration with a service principal. Create the single Claude API audience registration that all workloads in the tenant share.

**Entra refuses `https://api.anthropic.com` as the identifier URI.** Identifier URIs starting with `https://` must belong to a verified domain of your tenant, so most tenants cannot use that one. Switch to `api://<APP_ID>`, which is accepted everywhere.

**A Function cannot reach the Azure Instance Metadata Service (IMDS).** That service is unreachable from Functions, App Service, and Container Apps. Send the request to the URL in `IDENTITY_ENDPOINT`, with `api-version=2019-08-01` and the header `X-IDENTITY-HEADER` carrying the value of `IDENTITY_HEADER`.

**Azure issues a token, but it fails the federation rule's `oid` match.** Check whether the resource has multiple user-assigned identities along with an enabled system-assigned one. A request lacking `client_id` silently falls back to the system-assigned identity. Add `client_id=<IDENTITY_CLIENT_ID>` for the identity that the rule names.

**Requests began failing right after a second user-assigned identity was attached.** This is the same omission on a resource with no system-assigned identity. The `client_id` parameter fixes it, and Azure's advice is to send it every time.

**The audience does not match.** Decode the token and compare `aud` with the rule's `audience` field, since they must be identical. In a v2.0 token, `aud` is the `<APP_ID>` GUID, the client ID of the audience registration.